The web fetch tool normally runs on the Claude API side during the request, but it is deferred when Claude calls it in the same group of parallel tool calls as one of the developer's client tools. In that case the API returns the response with `stop_reason: "tool_use"` before the fetch has run. The fetch runs once the application sends back the client `tool_result` blocks.